**Q: One of our analysts switched the account she uses in Office on her Windows PC, and now all her Claude add-in chats seem to have vanished. Is there any way to get them back?**

Have her sign Office back into the original account. On Windows, the profile path that holds the Claude Office add-in's storage depends on which account Office is signed into. A different account means a different profile path, and therefore a different storage bucket, so the add-in is simply reading somewhere else.

The `claude-for-msft-365-install` plugin lists this change as reversible, with signing back in as the fix. A rebuilt machine or a wiped browser profile is another matter: there the data is gone and Anthropic cannot restore it.